**Troubleshooting: the usage report and the cost report tell different stories**

*Applies to:* the legacy Usage and Cost API in Claude Console organizations, meaning the usage endpoint (`/v1/organizations/usage_report/messages`) and the cost endpoint (`/v1/organizations/cost_report`). Both need Admin API credentials. New integrations belong on the Usage and Cost Analytics API (beta).

**Symptom: tokens are reported, but no matching cost exists.**
Check whether the traffic ran on Priority Tier. That tier has a different billing model, and the cost endpoint leaves its costs out. To see the traffic, filter or group the usage endpoint by `service_tier` and look for the value `priority`.

**Symptom: a charge exists, but the usage report shows nothing for it.**
The charge may be for code execution, which the usage endpoint does not include. It appears on the cost side, with `Code Execution Usage` in the description field.

**Symptom: requests sent a few minutes ago are absent from usage.**
Two delays are involved. Usage data typically lands within about 30 minutes after a request completes, and it can take longer. Separately, a time bucket (the fixed interval of `1m`, `1h` or `1d` that data is aggregated into) is returned only after it ends, so the UTC minute, hour or day in progress is never in the results. A bucket that closed within the last 30 minutes or so may be partial or empty; query it again later.

**Symptom: this morning's usage is visible in hourly buckets, yet today has no cost.**
This is expected. Cost data is daily, and a UTC day is published only after it has ended. Even then, the most recent day can be incomplete, so compare the two reports over earlier days.